An embedded resource, with the `type` value `resource`, references a server-side resource directly in a prompt message in the Model Context Protocol (MCP), version 2026-07-28. It brings server-managed content such as documentation, code samples or other reference materials straight into the conversation:

```json
{
  "type": "resource",
  "resource": {
    "uri": "resource://example",
    "mimeType": "text/plain",
    "text": "Resource content"
  }
}
```

A resource link (`resource_link`) behaves differently, because it supplies only a URI for the client to fetch.